**Q: What's in the calibration prep doc that `/performance-review calibration` produces?**

A: That document comes from the `performance-review` skill in the human-resources plugin of Anthropic's anthropics/knowledge-work-plugins repository. Under a header naming the review cycle, manager, team and period, it has six sections:

1. Team Overview, a table of employee, role, level, tenure, proposed rating and notes.
2. Rating Distribution, which counts the team's ratings.
3. Calibration Discussion Points, for ratings that may need discussion.
4. Promotion Candidates.
5. Compensation Actions.
6. Manager Notes, which hold context that the calibration group should know, such as team changes, org shifts and project impacts.